**Q: We built a custom "ask a human" tool and told the agent to call it before anything risky. We're moving to async tools in Claude Managed Agents. Is that enough?**

No. With async tools in Claude Managed Agents (beta, header `managed-agents-2026-04-01`), the agent calls tools from scripts, and a custom tool that asks a person for approval doesn't stop the agent's other work. The risky action can run while the question is still open.

Move the approval onto the action, in one of two ways:

- Set the `always_ask` permission policy on the tool that performs the action, so the call doesn't start until you allow it.
- Check the approval inside your code that performs the action.